Teams often find additional uses for AI while a pilot is still being implemented, and the resulting scope creep puts the pilot's timeline at risk. The discipline Anthropic recommends is to leave the current scope unchanged and write the new ideas down for later, so the schedule holds and no good idea disappears. Anthropic's Enterprise AI Transformation Guide calls that record a "next phase" backlog.